The `--plugin-dir` flag is what the skill-development skill in Anthropic's plugin-dev plugin uses for testing Claude Code plugin skills. The approach is to install the plugin locally with this flag, ask questions that should trigger the skill, and verify that the skill loads correctly.

```bash
# Test with --plugin-dir
cc --plugin-dir /path/to/plugin

# Ask questions that should trigger the skill
# Verify skill loads correctly
```